A treasury manager has a well-written procedure for approving payments, but a reviewer asks whether staff really followed it all year. A sound procedure on paper does not settle that. The audit-support skill in Anthropic's finance plugin treats it as operating effectiveness: did the control actually operate as designed throughout the testing period? Under the skill's SOX 404 methodology, this is evaluated through testing, using inspection, observation, re-performance and inquiry. Two conditions apply. The sample sizes must be sufficient to support a conclusion, and the testing must cover the full period of reliance. If the company relies on the payment approval for the whole year, evidence drawn from a single quarter would not meet the second condition. The skill distinguishes this from design effectiveness, which is evaluated through walkthroughs.